**Can I trust Claude with the math in my engineering spreadsheet?**

*I've been pasting equations into Claude and it works through them fine. I have a long load calculation for a structure that will actually get built. Can I just take Claude's final number and skip my usual check?*

Keep your usual check. Claude, Anthropic's AI model, can process mathematical equations and perform calculations, so asking it to work through your formulas is a reasonable use. The exception is any calculation that is complex or mission-critical, and a long load calculation for a real structure fits both descriptions. Results of that kind should be verified using specialized mathematical software or manual methods. Run the same calculation in a dedicated math tool, or work it out by hand, before you rely on Claude's number.